Gareth coordinates releases for a travel company and keeps a homemade sheet with columns for what each vulnerability is, where it lives, who owns it, and what changed lately. Filling it in means messaging engineers one by one.

Each finding in Claude Security, in beta for users on Claude Enterprise plans, already carries those details:

- Title: a short descriptive name.
- Severity: Critical, High, Medium, or Low.
- Category: the finding type, with its CWE ID when one applies.
- Location: the file path and line range, linked to the code. One finding can cite several files and repositories.
- Status: Open or Resolved, with the date it was found.
- Assignee: the person it is assigned to, if any.
- History: every change to the finding, newest first.

Gareth can read ownership from Assignee and recent activity from the top of History.